An operator reading gateway logs may see some Claude Code clients present two credential headers on `GET /v1/models?limit=1000` while others present one. The client version can explain it. An older client with `ANTHROPIC_AUTH_TOKEN` set sends only `Authorization`, and an older client without that variable sends only `x-api-key`. Sending the pair on the model discovery request requires Claude Code v2.1.248 or later, and those versions still omit either header when they have no resolved value for it.